# Worked example: setting up PR Steward with only the Claude Ship Admin permission

Priya wants PR Steward, the Claude feature that pushes commits to GitHub pull requests to address review feedback, on her team's private repository. She holds the Claude Ship Admin permission but not an Owner role. Either one is enough to turn PR Steward on, first for the Claude organization and afterward for each repository, but several pieces depend on other people.

**Before starting.** Priya checks that her Claude organization, managed at claude.ai, qualifies for PR Steward. She then asks Tomas, an Owner, for two things. The first is usage credits, which pay for PR Steward's work. The second is turning on the GitHub connector at **Organization settings > Connectors**, so that people in the organization can connect their GitHub accounts to Claude.

**On GitHub.** Priya is not an owner of the GitHub organization, so she asks the colleague who is to install the Claude GitHub App and link it to the Claude organization. She is an admin of the repository and can add the branch rules herself. Because the repository is private, she confirms that it has a paid GitHub plan. She also verifies that the GitHub account she connects to Claude has push access to the repository.

**During setup.** Priya goes back to Tomas after she turns on PR Steward for the organization. He sets the monthly spend limit, and she waits for that before enabling the repository. If PR Steward needs a build environment, choosing it is also his task.